**My manager wants a report on how the Claude model router is going. What data does the Analytics page actually give me?**

The "Auto model" page in Analytics covers Auto, the beta router in unified Claude for Enterprise plan organizations, in four parts:

- **Adoption** gives, week by week, the share of members using Auto and the share of their chats running on it.
- **Model mix** compares the share of chats on Opus, Sonnet, Haiku, and other models with the 30 days before Auto. It also separates Auto's picks from members' own picks.
- **Cost** shows how usage and spend per member changed since Auto was turned on.
- **Member feedback** summarizes the optional survey on Auto's performance that admins can send to end users.